When three designs were compared across several enterprise deployments, a single agent equipped with skills frequently produced higher quality than either a design with one prompt for everything or a design built on subagents, and its cost and latency per task were often lower too. These deployments gained from moving routers, planners and domain subagents into the main agent loop. Anthropic reported the pattern on October 22, 2026 and credited the finding to its Applied AI team.